`beta_agent_toolset(env)` in the Python SDK, spelled `betaAgentToolset(env)` in TypeScript, builds the tools used when you customize a self-hosted sandbox for Claude Managed Agents, where tool execution happens on your infrastructure. It is used together with a context created as `AgentToolContext(workdir=, client=, session_id=)`, and the tools it produces are passed to the lower-level `tool_runner()`. You need this path only to add or replace tools; `EnvironmentWorker` already runs the built-in toolset by default.